# Suffix patterns in Zoom Meeting granular scopes

The partner-built Zoom plugin in the anthropics/knowledge-work-plugins repository is a Claude plugin for planning, building and debugging Zoom integrations. Its OAuth reference file, `granular-scopes.md`, pairs Zoom API endpoints with granular OAuth scopes, which are colon-separated strings such as `meeting:read:poll`. A scope can appear in up to three forms: with no suffix, with `:admin` at the end, or with `:master` at the end. The forms on offer differ from one group of endpoints to another.

The PAC table shows the complete set. Its single endpoint, "List a user's PAC accounts", carries three scopes:

```
pac:read:list_pac_accounts
pac:read:list_pac_accounts:admin
pac:read:list_pac_accounts:master
```

Poll endpoints mostly follow the same three-form pattern, with one exception. "List past meeting's poll results" is given only `meeting:read:list_poll_results` and `meeting:read:list_poll_results:admin`. No other endpoint in the Polls table lacks a `:master` scope.

The Reports table drops the unsuffixed form entirely. Each of its endpoints takes a read scope shaped `report:read:<resource>`, and each is listed with `:admin` and `:master` only. A bare `report:read:` scope with no suffix never appears there, and neither does a write, update or delete scope.

SIP Connected Audio also has no unsuffixed scopes. Its strings begin with `sip_connected_audio:` and cover five resources: `callout_countries`, `internal_numbers`, `settings`, `trunks` and `numbers`. Some of its endpoints list both `:admin` and `:master`, while others list `:master` alone.

| Table | No suffix | `:admin` | `:master` |
|---|---|---|---|
| PAC | yes | yes | yes |
| Polls | yes | yes | all but past poll results |
| Reports | no | yes | yes |
| SIP Connected Audio | no | some endpoints | yes |